**How does a request from Anthropic physically get to my proxy?**

First time with MCP tunnels in Claude Enterprise. I pictured Anthropic dialing into our network, but the install seems to connect outward.

**Answer:** Outward is correct. The tunnel client in your network makes an outbound TLS connection. On the second hop of a request's path, the leg from Anthropic to your proxy, the request crosses Anthropic's content delivery network (CDN) and arrives at the proxy through that client's connection.

A connect token authenticates the outbound connection. Its purpose is to stop any client without a valid token from receiving requests meant for your tunnel. Someone who steals the token can divert requests, though the separate TLS session from Anthropic to your proxy keeps them from reading the contents with that token alone.